**What are the default pruning and compaction numbers in the computer-use-best-practices demo, and when would I change them?**

This claude-quickstarts demo from Anthropic ships with:

```
image_prune_min=3
image_prune_interval=40
autocompaction_trigger_tokens=150_000
```

The first two govern screenshot pruning, and the third is the input-token level at which the server summarizes the conversation. They are tuned so that screenshot-heavy runs prune before ever reaching that trigger, while screenshot-light runs neither prune nor summarize.

The README suggests two adjustments. If your workload is consistently short, set `image_prune_strategy="none"` and leave summarization as a rare safety net. If it is consistently long and visual, lower `image_prune_interval` and keep summarization for the text that pruning cannot remove.